A technical publisher drafts very long equipment manuals with Claude in overnight bulk jobs. Outputs keep hitting the length ceiling, so the Go service splits each manual into pieces and stitches the answers together.

For jobs sent through the Message Batches API, which processes Messages API requests asynchronously, a beta can lift that ceiling. The `output-300k-2026-03-24` beta raises the cap on `max_tokens`, the output limit of a request, to 300,000 for batches on supported models. Claude Opus 5.6 and Claude Sonnet 5.6 are not among them.

With the Claude Go SDK, name the beta in `Betas` on `BetaMessageBatchNewParams`:

```go
params := anthropic.BetaMessageBatchNewParams{
    Betas:    []anthropic.AnthropicBeta{"output-300k-2026-03-24"},
    Requests: requests, // BetaMessageBatchNewParamsRequest values
}
```

Create the batch through `client.Beta.Messages.Batches`. On a supported model, each request's `MaxTokens` can then be set as high as 300,000.